The RE Roll-Forward check in the 3-statement-model skill's formula reference (anthropics/financial-services) takes prior retained earnings (RE), adds net income (NI) and stock-based compensation (SBC), subtracts dividends (Div), and compares the result with retained earnings on the balance sheet (BS). Its companion, the DTA Tie-Out, compares the deferred tax asset in the net operating loss (NOL) schedule with the one on the balance sheet. Both differences must be 0.

```
RE Roll-Forward:        = Prior RE + NI + SBC - Div - BS RE  (must = 0)
DTA Tie-Out:            = NOL Schedule DTA - BS DTA      (must = 0)
```